# Questions and answers: WebFetch or `curl` in Claude Code

**What does WebFetch give Claude?**
For most pages it gives an answer, not the page's full text. Claude asks a question about the page, a separate model call reads it, and the reply comes back to Claude. The URL may be one you typed or one Claude found, for instance in a WebSearch result.

**Can WebFetch check my app on `localhost`?**
It can't. The tool refuses `localhost` and any hostname lacking a dot, such as an intranet host called `wiki`. Ask Claude to run `curl` against the server through the Bash tool, which executes shell commands in your environment.

**Why did Claude come back with only a new URL?**
The site redirected to a different host. WebFetch returns the new URL and no content whenever the host changes by more than gaining or losing `www.`. Tell Claude to fetch that URL.

**How do I block a site, or make Claude Code ask about it?**
A `WebFetch(domain:...)` rule in `deny` blocks the domain, and the same rule in `ask` requires a prompt.

**How do I switch the tool off?**
Set `CLAUDE_CODE_DISABLE_WEB_FETCH` to `1`, or deny the bare tool name:

```json
{
  "permissions": {
    "deny": ["WebFetch"]
  }
}
```

**Does that cut Claude off from the web?**
Not on its own. If Bash is allowed and commands run outside the sandbox, `curl`, `wget` and other tools can still reach any URL.